**Q: I assumed every slash command in Claude Code ends up as a turn for Claude, so I'd have to wait for it to finish whatever it's doing. Is that always true?**

It isn't true of a command added by a mod. A mod is a Claude Code plugin made of JavaScript or TypeScript event handlers that run inside Claude Code. It can add a `/command` that runs the mod's own function at once. No Claude turn is involved, and the command runs even while Claude is working, so you don't have to wait.

Choose a mod command when typing `/command` should execute your code directly. Mods work in the Claude Code CLI, the Code tab of the Claude Desktop app, and the VS Code extension.